Recycling a tab label too early breaks a rule of the browser use tool (`browser_toolset_20260801`) on the Claude API. As long as an earlier result shows a tab called `tab-2` as open, that string is unavailable for a different tab. Beyond this, the format is flexible. Page identifiers from the automation library and home-grown counters both work, provided the string is stable, has between 1 and 4,096 characters, and contains no control characters or Unicode line or paragraph separators. The label in question is the `tab_id`, which your application assigns.